**`/v1/messages` and `/v1/chat/completions`: where refusal details appear**

`/v1/messages` and `/v1/chat/completions` on the Claude API report a linked billing refusal (Claude Platform OAuth, beta) in different places:

| Endpoint | Error code | Request ID header |
| --- | --- | --- |
| `/v1/messages` | `error.details.error_code` | `request-id` |
| `/v1/chat/completions` | Not sent | `x-request-id` |

A `401` for an access token is the exception, since it uses `request-id` on both. Whichever endpoint you call, log the request ID along with the entire `error.message` for each request that is refused.